The Helm chart serves two roles in Claude Managed Agents self-hosted sandboxes, the beta feature that executes an agent's tools on your infrastructure. It is what you should use if you run sandboxes on Kubernetes, and it is one way to launch a separate sandbox for each session. Two alternatives also launch one sandbox per session: a spawn script and the SDK poller.